An IT lead at a small publishing house is deciding which domains to open for staff who chat with Claude in the browser and the desktop program. Management wants the list short, so she asks what would actually break if `*.claudemcpcontent.com` stayed closed.

The damage is limited to one feature. With that domain blocked, Claude Desktop and claude.ai keep functioning, but interactive widgets don't load. These widgets are how the apps display certain tool results within a conversation, such as the MCP Apps offered by some connectors. If her staff depend on connectors that show results this way, she should allow `*.claudemcpcontent.com`, wildcard included, since the widgets come from generated subdomains. The Anthropic CDN hosts `assets-proxy.anthropic.com` and `*.claudeusercontent.com` carry higher stakes: blocking them can stop the apps from loading.